Looking for an auth field on an MCP server entry in a Claude Managed Agents agent turns up nothing, because entries in `mcp_servers` have only this shape:

```
{type, name, url}
```

Authentication takes a different route. The credential is saved in a vault, the store that Managed Agents uses for credentials, by calling `client.beta.vaults.credentials.create`. The session then lists the vault in `vault_ids`, which makes the credential available to it. Before the first run, confirm that every declared MCP server has a vault credential.